A logistics company has merged with a competitor, and its IT lead, Priya, must move staff logins to the other firm's sign-in system. Employees already reach Claude through the company login, and she wants them to keep their access.

Her case fits the procedure for switching a Claude or Claude Console organization to a different identity provider (IdP), the service that authenticates employees for single sign-on (SSO). The procedure is a fixed sequence of steps designed to preserve user access and avoid disruption: it winds down provisioning from the old IdP, deletes the old SSO connection, and then sets up the new provider.

It applies only to organizations that already have SSO configured. An organization connecting an IdP for the first time follows the first-time SSO setup instructions instead. Priya needs the Owner or Primary Owner role on a Team or Enterprise plan, or the Admin role in Claude Console.